Each month the engineering manager of a sheet-music search engine copies Claude consumption and spending figures by hand into a planning deck. A developer on the team offers to pull both with a script and asks whether one request returns everything.

It takes two. Usage and cost analytics is a beta resource of the Claude Platform Admin API, split into separate lists:

| List | REST path | Python SDK | CLI |
| --- | --- | --- | --- |
| Usage | `/v1/organizations/analytics/usage` | `client.beta.organization.analytics.usage.list` | `ant beta:organization:analytics:usage list` |
| Cost | `/v1/organizations/analytics/cost` | `client.beta.organization.analytics.cost.list` | `ant beta:organization:analytics:cost list` |

This Usage and Cost Analytics API serves Console and Claude Enterprise organizations alike. It is separate from the Claude Enterprise Analytics API, although both share the `.analytics` accessor. The older reports, `GET /v1/organizations/usage_report/messages` and `GET /v1/organizations/cost_report`, are legacy but still supported; they are not in the SDKs and need raw HTTP.